**Volunteering to test someone else's proposal**

A freelance developer named Olu wants a Model Context Protocol (MCP) feature to land. Its author is busy, the required tests are unwritten, and Olu assumes that only the author may supply them.

He can write them himself. For a Specification Enhancement Proposal (SEP), the conformance scenario may come from anyone: the SEP author, an SDK maintainer or any other contributor. The scenario is the test in the MCP conformance repository that a Standards Track SEP with observable protocol behavior needs before reaching `final`.

Two parties check the work. The SEP's sponsor, the Maintainer or Core Maintainer acting for the sponsoring group, confirms that the scenario exists and that the traceability file `sep-NNNN.yaml` covers every normative statement. The conformance repository's maintainers review Olu's scenario pull request for technical correctness.